**Explaining a month of Claude Haiku 4.5 spend to finance, line by line**

This sample statement uses invented volumes and the listed Claude Haiku 4.5 rates. MTok means one million tokens.

| Line | Volume | Rate per MTok | Cost |
| :-- | :-- | :-- | :-- |
| Input | 40 MTok | $1 | $40.00 |
| Output | 6 MTok | $5 | $30.00 |
| 5-minute cache writes | 2 MTok | $1.25 | $2.50 |
| 1-hour cache writes | 1 MTok | $2 | $2.00 |
| Cache reads | 50 MTok | $0.10 | $5.00 |
| Batch input | 20 MTok | $0.50 | $10.00 |
| Batch output | 4 MTok | $2.50 | $10.00 |
| Total | | | $99.50 |

*Cache lines.* Putting tokens into the prompt cache is dearer than sending them as ordinary input, and the 1-hour write is double the base rate. Reading them back costs a tenth of the base rate.

*That tenth is not universal.* A cache read is a percentage of each model's own base input price. It is 10% on Claude Haiku 4.5 and on any model outside two groups: Claude Opus 5.5, Opus 5.6, Sonnet 5.5 and Sonnet 5.6 bill 5%, and Claude Fable 5.1, Fable 5.2, Mythos 5.1 and Mythos 5.2 bill 2.5%.

*Batch lines.* Requests sent through the Batch API are half price in both directions, which turns $1 and $5 into $0.50 and $2.50.

*A cheaper option.* Claude Haiku 4.5 is a legacy model. Claude Haiku 5.5 is priced from $0.10 input and $0.50 output per MTok. At those starting rates, the same token counts on the first two lines would come to $4 and $3. Treat that as a lower bound, because the prices are quoted as "from".